# Four destinations for MCP data in a Claude API call

An application that manages its own Model Context Protocol (MCP) client receives tools, prompts and resources from the server in MCP's types. The Anthropic Python SDK offers conversion helpers in `anthropic.lib.tools.mcp` (the `mcp` extra, Python 3.10 or later). A simple way to remember them is by where each result goes. In the snippets, `client = AsyncAnthropic()` and `mcp_client` is an initialized MCP `ClientSession`.

**The `tools` argument of the tool runner.** `async_mcp_tool(tool, mcp_client)` converts one tool. Passed to `client.beta.messages.tool_runner()`, the converted tools are executed automatically, so the application contains no execution step of its own.

**The `messages` list.** An MCP prompt holds messages, and `mcp_message` converts them one at a time:

```python
prompt = await mcp_client.get_prompt(name="my-prompt")
response = await client.beta.messages.create(
    model="claude-opus-5-6",
    max_tokens=1024,
    messages=[mcp_message(message) for message in prompt.messages],
)
```

**The `content` of a single message.** `mcp_resource_to_content` produces a content block, which can sit beside a text instruction:

```python
resource = await mcp_client.read_resource(uri="file:///path/to/doc.txt")
response = await client.beta.messages.create(
    model="claude-opus-5-6",
    max_tokens=1024,
    messages=[{
        "role": "user",
        "content": [
            mcp_resource_to_content(resource),
            {"type": "text", "text": "Summarize this document"},
        ],
    }],
)
```

**The `file` argument of an upload.** `mcp_resource_to_file` makes a file object instead, and the upload result carries the file's ID:

```python
file_resource = await mcp_client.read_resource(uri="file:///path/to/data.json")
uploaded = await client.files.upload(file=mcp_resource_to_file(file_resource))
print(uploaded.id)
```

Resources are the only MCP type with two helpers. Both paths begin with `read_resource`, and the choice depends on whether the resource should appear in a message or be uploaded as a file.